A front-end developer is building a small console view for his team's agent. Right now it dumps every object that the agent emits into one long log, and colleagues can't tell Claude's answer apart from everything else.

Messages from the TypeScript Claude Agent SDK carry a `type` that he can sort on. The `query()` function returns an async iterable of messages, and the SDK's Hello World example describes three types. A `system` message holds system-level messages and prompts. An `assistant` message is one of Claude's responses and contains the actual message content. A `result` message holds tool execution results. He branches on the type inside the loop, where `q` is the value returned by `query()`:

```typescript
for await (const message of q) {
  if (message.type === 'system') {
    // System-level messages and prompts
  } else if (message.type === 'assistant') {
    // Claude's responses
  } else if (message.type === 'result') {
    // Tool execution results
  }
}
```